# Troubleshooting: "Malformed Tool(content) rule" in Claude Code

**Symptom.** An interactive Claude Code session opens with the invalid-settings dialog, or `claude doctor` output includes a message like this one:

```text
Invalid permission rule "Bash(ls) x" was skipped: Malformed Tool(content) rule. Rules take the form Tool or Tool(content) and must end at the closing ")"; parentheses inside the content are literal
```

**Cause.** One of your settings files holds a permission rule that is neither a plain tool name (`Tool`) nor a tool name followed by content in parentheses (`Tool(content)`). Two examples are characters left after the closing parenthesis and a missing opening or closing parenthesis. In the message above, the stray `x` after `Bash(ls)` is the problem.

**Effect.** Claude Code skips the rule, so it isn't in force until you repair it.

**Fix.** Open the settings file listed with the message and rewrite the rule so that the closing parenthesis is its final character:

```text
Bash(ls) x     before: text follows the closing parenthesis
Bash(ls *)     after: the rule ends at the closing parenthesis
```

**What to leave alone.** Nested parentheses aren't the fault. Claude Code treats parentheses inside the content as literal text, so a path rule for a directory with a year in its name, such as `Edit(./Finance (2024)/**)`, already works and requires no escape characters.

**Older wording.** Before v2.1.260, Claude Code reported a rule with unmatched parentheses as `Mismatched parentheses`. On one of those versions, that phrase points to a rule whose parentheses don't pair up.